# Worked example: exchanging an STS token at the Claude API by hand

An engineer has just connected an ECS task to the Claude API through Workload Identity Federation, the feature that trades an AWS-signed identity token for a Claude API access token. Before writing any SDK code, she wants proof that the exchange works, so she runs it directly from inside the task with the `aws` CLI and curl.

The first command asks STS for a JSON Web Token (JWT) with the Anthropic audience and stores it in `JWT`. The second sends it to the token endpoint, `https://api.anthropic.com/v1/oauth/token`.

```bash
JWT=$(aws sts get-web-identity-token \
  --region us-east-1 \
  --audience "https://api.anthropic.com" \
  --signing-algorithm RS256 \
  --duration-seconds 300 \
  --query WebIdentityToken --output text)

curl -sS https://api.anthropic.com/v1/oauth/token \
  -H "content-type: application/json" \
  -d @- <<JSON
{
  "grant_type": "urn:ietf:params:oauth:grant-type:jwt-bearer",
  "assertion": "$JWT",
  "federation_rule_id": "fdrl_...",
  "organization_id": "00000000-0000-0000-0000-000000000000",
  "service_account_id": "svac_...",
  "workspace_id": "wrkspc_..."
}
JSON
```

The body is JSON. The JWT travels in `assertion`, and `grant_type` is the fixed string `urn:ietf:params:oauth:grant-type:jwt-bearer`. She replaces the four placeholders with her own values: a federation rule ID beginning `fdrl_`, her organization's UUID, a service account ID beginning `svac_` and a workspace ID beginning `wrkspc_`.

Her first attempt returns HTTP `401` with an `authentication_error` whose message is only `Authentication failed`. That response is opaque, so she opens the authentication history page in the Claude Console, at `platform.claude.com/keys/workload-identity?tab=history`, where the deny reason appears.

After she corrects the setup, the same commands succeed. The response now holds an `access_token` that begins with `sk-ant-oat01-`, along with `expires_in`, which is measured in seconds.